A nightly job for a bike-share operator holds the identifier of the ridership deck that Claude built. What remains is getting the actual bytes onto disk so the deck can be attached to a morning email.

The Files API handles this step. A file made by an Agent Skill, such as the PowerPoint Skill `pptx`, is saved in the code execution container, and the Claude Messages API response refers to it by file ID. In the Python SDK, `client.files.download` fetches the file and `write_to_file` saves it:

```python
import tempfile
from pathlib import Path

if file_id:
    output_path = Path(tempfile.gettempdir()) / "ridership.pptx"
    file_content = client.files.download(file_id=file_id)
    file_content.write_to_file(output_path)
    print(f"Presentation saved to {output_path}")
```

Here `file_id` starts as `None` and is set while parsing the response, so the `if` check skips the download when no ID was found. This example writes to the system temp directory.